Users of a plant-identification app upload photos, and sometimes a care-guide document too. When an answer looks wrong, the developer opens the recorded conversation hoping to look at the picture. He finds the user's words and Claude's reply, but where the photo belongs there is only a label for the kind of content.

Nothing is misconfigured. Claude API OpenTelemetry tracing, even in Full content mode (`content` in the Anthropic SDK), represents images and documents by their type alone. Full content adds model prompts and responses to spans, the steps that make up a trace, yet the picture or file itself isn't carried.

The span can tell him that an image or a document was part of the exchange and show the text around it. To inspect the actual photo, he needs to get it from somewhere other than the trace.